A mobile developer working in a large repository opens his terminal in the folder of his own app, asks for a review of exposed code, and sees it decline to begin. The attack surface analysis in the Claude Security plugin for Claude Code covers the whole checkout and refuses to start in a subfolder. He has to open Claude Code at the repository's root instead.

From there, he can start the analysis in either of two ways. One is to type the command:

```
/claude-security:attack-surface-analysis
```

The other is to ask in plain words, for example "run an attack surface analysis of this repository". The analysis then asks him to confirm before it starts anything, since it can take one to two and a half hours and uses many tokens.